**Before and after: a shipping-cost calculator on Claude Sonnet 5.6**

A logistics tool sends Claude Sonnet 5.6 a long rate sheet with worked examples, then asks for one price. It calls the Claude API with JSON request bodies and uses prompt caching, where a `cache_control` marker (a breakpoint) caches the prompt prefix up to that point.

*Before:*

```json
"messages": [
  {"role": "user", "content": [
    {"type": "text", "text": "<rate sheet and examples>"},
    {"type": "text", "text": "Cost for 14 kg to zone 3? Number only", "cache_control": {"type": "ephemeral"}}
  ]},
  {"role": "system", "content": "A fuel surcharge of 6% applies today."}
]
```

This version has two faults. The breakpoint sits on the question, which differs on each call, so every request writes a separate cache entry and no request reads one. With a fixed preamble and a changing final question, the marker belongs where the shared portion stops.

The second fault concerns the `role: "system"` entry, a mid-conversation system message. On Claude Sonnet 5.6, one placed right after a question that asks only for a calculation's result can make the model skip thinking and return a wrong figure. The remedy is to move that text into the user message, ahead of the question.

*After:*

```json
"messages": [{"role": "user", "content": [
  {"type": "text", "text": "<rate sheet and examples>", "cache_control": {"type": "ephemeral"}},
  {"type": "text", "text": "A fuel surcharge of 6% applies today."},
  {"type": "text", "text": "Cost for 14 kg to zone 3? Number only"}
]}]
```

One user message now holds a cached block and uncached blocks side by side. The rate sheet carries the only marker. The question has none because it changes on every request, and the surcharge note sits after the breakpoint, so changing it leaves the cached rate sheet readable.